The `spend_summary` object in the example response of the Claude API's beta Get Spend Limit Increase Request endpoint has nine fields. They are `actor`, `amount`, `auto_raise`, `currency`, `period`, `period_to_date_spend`, `scope`, `source` and `spend_limit_id`. In that example, `actor`, `auto_raise`, `scope` and `source` are nested objects, and the remaining five fields hold strings.